Defining outcomes, which means telling an agent session what the finished result should be so that it iterates toward it, is part of Claude Managed Agents and has beta status. Its beta header is `managed-agents-2026-04-01`. The feature is offered in beta on three platforms: the Claude API, Claude Platform on AWS, and Claude Models on Google Cloud (Anthropic managed).